**Q: Can my OAuth authorization server apply per-user rules based on a workload authorization grant from self-hosted Claude Managed Agents?**

Not from the grant, because it identifies the agent and not a user. A workload authorization grant carries the agent's ID, a tenant ID, and a workspace ID. In the documented grant setup, the tenant and workspace IDs are always `default`, so those two values won't distinguish one caller from another either.

The grant can hold two more values, both taken from the `wag` vault credential: any scope set on that credential, and any authorization server tenant (`aud_tenant`) set on it.